Setting up Claude Managed Agents through Terraform on Claude Platform on AWS covers agents, environments, vaults, vault credentials, skills, memory stores, and memories. The Anthropic Terraform provider's types for them are `anthropic_beta_agent`, `anthropic_beta_environment`, `anthropic_beta_vault`, `anthropic_beta_vault_credential`, `anthropic_skill`, `anthropic_beta_memory_store`, and `anthropic_beta_memory`. Workspaces, external keys, and OpenTelemetry destinations map to `anthropic_workspace`, `anthropic_external_key`, and `anthropic_telemetry_destination`. Any data sources that those ten resources have are supported too. The AWS list also includes the `anthropic_models` data source, `anthropic_compliance_settings`, `anthropic_beta_workspace`, `anthropic_beta_skill`, and `anthropic_beta_telemetry_destination`. The `beta_` types call beta APIs.